Meeting notes pile up quickly in a small team's iPad app, and the engineer who maintains it wants a short summary at the top of each note, along with a list of the names mentioned. The job is simple, and she wants it to run fast on the tablet itself.

Apple's on-device models are suited to this kind of work. Developers reach them through Apple's Foundation Models framework, which offers native access to models from Swift. Anthropic's June 8, 2026 announcement of Claude support for the framework describes the on-device models as the option for fast, local tasks like summarization or extraction. Her two features match those examples: condensing a note is summarization, and pulling out names is extraction. The handoff to Claude is meant for requests that call for more, such as multi-step reasoning or code generation.